A backend developer is tired of finishing a feature, running a security check at the end, and then reopening work he thought was done. He would prefer that problems surface while the code is still being written.

Anthropic moved its own reviews to that earlier point. Deputy CISO Jason Clinton wrote on July 21, 2026 that his team had started with a CLAUDE.md instruction to run the `/security-review` command as a final step before opening a pull request. By the time of his article, these reviews took place while Claude generated the code.

The mechanism is a security guidance plugin. Once it is installed, Claude reviews the conversation and the code as it goes. It suggests security improvements and addresses common vulnerabilities in the same session in which it generates the code.